Yuki, a data analyst, has opened a blank notebook to test how well Claude answers her team's questions. She knows Python but has never called Claude from code and wants the first cell right.

The Claude Cookbook recipe "Building evals" (March 3, 2024) begins its eval code with the Anthropic Python SDK. It installs the `anthropic` package, imports the `Anthropic` class, creates a client, and stores the model under test in a constant:

```python
%pip install anthropic
from anthropic import Anthropic

client = Anthropic()
MODEL_NAME = "claude-opus-4-8"
```

The recipe's code-based example then uses both names to fetch an output for each test question, with a small `max_tokens` because the answer is only a number:

```python
def get_completion(messages):
    response = client.messages.create(model=MODEL_NAME, max_tokens=5, messages=messages)
    return response.content[0].text
```